**Q: How would I recognize a request for the mouse position among the tool calls in Claude's beta Messages API?**

Look for a `BetaComputerCursorPositionToolUseBlock`. It belongs to the computer toolset's `cursor_position` tool, which gets the current (x, y) pixel coordinate of the cursor. Three fields have fixed values: `type` is `"tool_use"`, `name` is `"cursor_position"`, and `toolset_name` is `"computer"`. The block also has an `id` string that matches the pattern `^[a-zA-Z0-9_-]+$`, plus an `input` of type `BetaComputerCursorPositionInput`, for which no fields are listed. An optional `caller` field may be present too. Matching on `name` together with `toolset_name` identifies the call.